**How to get access to Claude in Amazon Bedrock**

Anyone who wants to use Anthropic's Claude models in Amazon Bedrock begins in one place, the Amazon Bedrock console. Two actions are involved, and both take place there.

1. Visit the Amazon Bedrock console. This is the starting point for working with Claude in Amazon Bedrock.
2. Request Claude model access in that console. The request is the way a user obtains access to Claude models in Amazon Bedrock.

The phrase "model access" here means being able to use Claude models in Amazon Bedrock. It is something a user asks for, so the visit to the console is the first action and the request is the second.

Consider a developer whose team has decided to try Claude in Amazon Bedrock. She opens the Amazon Bedrock console and, from within it, makes her request for Claude model access. If she wants guidance along the way, there is a blog post with a step-by-step walkthrough of requesting Claude model access in the Amazon Bedrock console.